While waiting for IT to issue him a token, a data engineer named Kwame thinks about pasting his own cloud-provider credentials into the Gateway sign-in form of the Claude add-in for Excel. He uses Claude Code daily and assumes the add-in keeps secrets in the operating system's keychain in the same way.

It can't, and he should wait for the token. The Claude add-in for Microsoft 365 runs in a sandboxed iframe inside Microsoft applications, so it has no way to use the OS keychain as Claude Code does. On the LLM gateway path, the add-in stores credentials locally in the browser's localStorage within that iframe, and they are not synced to Anthropic's servers. Users should therefore enter only tokens issued by the gateway, the proxy that their organization runs, and not raw cloud-provider credentials.